For a team that wants to work on one doc, deck, design or dashboard alongside Claude, the way in is to share a link, which is private by default. Teammates and Claude then work on the same item. This collaborative editing is a capability of Claude Artifacts, Anthropic's feature for content made through a conversation with Claude.